**Q: Honest question from someone who hates clutter: why do Agent Skill examples stick version numbers on every command? Can't I just name the tool?**

Keep the version numbers. One-off commands in an Agent Skill, meaning commands that call an existing package straight from `SKILL.md`, should pin the tool version so that the command behaves the same over time. For ESLint through `npx`, that looks like `npx eslint@9.0.0`.

Each runner has its own way to write the pin:

```bash
uvx ruff@0.8.0 check .
pipx run 'ruff==0.8.0' check .
bunx eslint@9 --fix .
deno run npm:create-vite@6 my-app
go run golang.org/x/tools/cmd/goimports@v0.28.0 .
```

In these examples `pipx` puts `==` inside quotes, while `uvx`, `npx`, `bunx`, `deno run` and `go run` attach the version with `@`.